**I heard a community lender called Pacific Community Ventures uses Claude for both worker surveys and loan underwriting. Is that right?**

Yes, though the two were at different stages. Pacific Community Ventures (PCV), a Bay Area community development financial institution, uses Claude across its work. One use is a voice survey tool that gathers candid feedback from workers. Another is an underwriting co-pilot, which was still in early development in June 2026, when Chief Data Officer Sachi Shenoy and CEO and President Bulbul Gupta spoke with Anthropic about PCV's AI work.